**I found a folder called `managed_agents/example_data/orchestrate` in the claude-cookbooks repo. What is it for?**

That directory in the anthropics/claude-cookbooks repository is a self-contained mock of a maintainer workflow, the kind where someone takes an issue and drives it all the way to a merged pull request. It serves as input for `CMA_orchestrate_issue_to_pr.py`, a cookbook for Claude Managed Agents, which is Anthropic's hosted runtime for stateful, tool-using agents. The cookbook zips up the whole directory and hands the archive to the agent. Inside are a fake `gh` script, a bug report, some buggy source files and their failing tests, so the agent has what it needs for the exercise in one place.